Which tiles of hashes can a client of the beta Access Transparency log cache? A tile that has filled never changes again, so the Compliance API sends it with `Cache-Control: private, max-age=604800, immutable`. One that is still filling gets replaced as the tree grows, and its header is `Cache-Control: private, no-store`. The first kind is called a full tile and the second a partial tile.